Writing a bare symbol for `model` or `service_tier` is valid in the Anthropic Ruby SDK, as the call below shows. To keep the tagged type information that links each symbol to its enum, swap in the constants `Anthropic::Model::CLAUDE_OPUS_5_6` and `Anthropic::MessageCreateParams::ServiceTier::AUTO`. Both styles are accepted because the SDK gives enum parameters what it calls a "relaxed" type.

```ruby
anthropic = Anthropic::Client.new
anthropic.messages.create(
  max_tokens: 1024,
  messages: [{role: "user", content: "Hello, Claude"}],
  model: :"claude-opus-5-6",
  service_tier: :auto
)
```